**Many users, one command log**

An application serving several people through the Claude API bash tool (`bash_20250124`) may collect all executed commands in a shared audit log. A line showing only the command and its output doesn't reveal who triggered it or which tool call it answered. Each record should therefore carry details that lead back to the originating request in the application. Good candidates are the end user and the identifier of the tool call, the `tool_use_id`.